One organization ID is not enough when a single key in your key management service serves more than one Anthropic organization. If a company runs two organizations on the same key, both Anthropic organization IDs go on it. This is the rule on Claude Platform and Claude Enterprise for a customer-managed encryption key (CMEK) that is shared between organizations.